`budget_tokens`, assistant prefill and the sampling parameters are treated differently by the two Haiku versions on the Claude API. Claude Haiku 5.5 returns HTTP 400 for `thinking: {type: "enabled", budget_tokens: N}`, for a prefill, for a non-default `temperature` or `top_p`, and for any `top_k`. On API version `2026-10-21` it rejects any value of all three sampling parameters. Claude Haiku 4.5 accepts `budget_tokens` and prefill on every API version, while it takes the sampling parameters only on `2023-06-01`.